**The `$schema` field in MCP schemas**

The `$schema` field lets a JSON Schema used in the Model Context Protocol (MCP), specification 2026-07-28, declare a dialect other than the default 2020-12. Schemas MAY include it. This example declares draft-07:

```json
{
  "$schema": "http://json-schema.org/draft-07/schema#",
  "type": "object",
  "properties": {
    "name": { "type": "string" },
    "age": { "type": "integer", "minimum": 0 }
  },
  "required": ["name"]
}
```

Only 2020-12 support is mandatory for MCP implementations. One that does not support the declared dialect MUST return an appropriate error saying so.